**Rule file locations for the security-guidance plugin**

`claude-security-guidance.md` is the Markdown file that gives extra review context to the security-guidance plugin, a Claude Code plugin that has Claude review its own code changes for vulnerabilities. The plugin searches three scopes for it, however the plugin was enabled:

- User: `~/.claude/claude-security-guidance.md`, applied to every project on the machine
- Project: `.claude/claude-security-guidance.md`, checked in with the repository
- Project local: `.claude/claude-security-guidance.local.md`, for personal overrides, to be added to `.gitignore`

The custom pattern file `security-patterns.yaml` is looked up in these same locations.